**I've got a stack of older decks in Beautiful.ai. I'm assuming the plugin for Claude only touches presentations it generated itself, right?**

No, it isn't limited that way. The Claude marketplace listing for the Beautiful.ai plugin says you can keep working on the deck it just built or on any deck you already have. The kinds of changes named are the same in either case: it can rewrite slides, add new ones or redesign them, it can add images, and it can restructure the deck. An older presentation of yours is therefore as valid a starting point as one the plugin created a moment ago in the chat.